Connected payroll, HR, tax, ledger, payments and support systems hand back more information about a person than a deliverable calls for. Anthropic's small-business plugin cites this excess as the reason for a plugin-wide rule: a skill may use a personal field to get its work done but must never reproduce that field. The rule does not vary from skill to skill, and it is written in the shared personal-data file, `small-business/shared/personal-data.md`, in the anthropics/knowledge-work-plugins repository on GitHub.